A technical writer shares a launcher that gives Claude Code a style-guide file through `--append-system-prompt-file` and a one-off note through `--append-system-prompt`. It works on her laptop. On a contractor's machine, `claude` exits with code 1 and a message naming those two flags.

The contractor's Claude Code is older than v2.1.283. Before that version, two pairs conflicted: `--system-prompt` with `--system-prompt-file`, and `--append-system-prompt` with `--append-system-prompt-file`. The error named whichever pair had been passed. Since v2.1.283, those pairs combine instead.

On the older version, the contractor can keep one form of the flag and merge the note into the file before launching. One similar pair did not change: `--append-subagent-system-prompt` with `--append-subagent-system-prompt-file` still makes `claude` exit with code 1.